Claude's fixed effective resolution limits what it can read in an image. A Claude model such as claude-fable-5 sees an image once, at that resolution, and has no way to lean in for a closer look by itself. If a chart label or a pair of closely spaced lines is too small at that resolution, prompting cannot recover it, however the request is worded. The Claude Cookbook notebook on giving Claude a zoom tool addresses this limit with a tool that returns a magnified crop of a requested region.